For a product launch campaign, the campaign-plan skill of Anthropic's marketing plugin sets out five success metrics. Signups or trials show adoption of the new product. Activation rate covers users who complete the key first action. Media coverage means earned media hits. Social buzz takes in mentions, shares and an engagement spike. Feature adoption measures usage of the specific features that were launched.